A buyer has a spreadsheet of part usage that someone exported a good while ago. He plans to take the yearly quantity from it and ask three new vendors to price against that number.

The `supplier-escape-to-alternate-source` skill in the Claude for Manufacturing plugin tells Claude to check the freshness of the usage and demand exports before quoting a volume to a supplier. Its reason is that a stale export understates demand, and a supplier priced against the wrong annual volume returns a bid nobody can use. The skill also tells Claude to state the window each figure came from, so the buyer can see what period a volume covers. The demand picture is part of the request for quote built in step 4 through `supplier-quote-request`, alongside the drawing, quality clauses and commercial terms.